**Choosing the tab for a drag or mouse press in Claude's browser toolset**

By default, a drag with `left_click_drag` or a press with `left_mouse_down` in the Claude Messages API's browser toolset lands in the active tab. To direct either action at a particular tab, the input names that tab in an optional field that accepts a string or null. In both `BrowserLeftClickDragInput` and `BrowserLeftMouseDownInput`, the field is `tab_id`, declared this way:

```
tab_id: optional string or null
```